An in-house lawyer at a media company has a pile of records matching a former subscriber's request, and she doubts that all of it has to be handed over or erased.

Step 4 of the dsar-response skill, in Anthropic's privacy-legal plugin (claude-for-legal repository), is exemption analysis for a Data Subject Access Request (DSAR), and it begins from the point that not everything gets produced or deleted. Claude is told to research the applicable rule first. For each item, it identifies every exemption that plausibly applies under the regime in scope, such as third-party privacy, privilege, trade secret, security, legal obligation to retain, establishment or defense of legal claims, transactional necessity, backup rotation accommodations and freedom of expression. Each needs a pinpoint cite to the controlling statute, regulation or case. Because exemption scope varies by jurisdiction and regime, Claude is to verify currency and flag uncertainty.